To lock a vendor out of reading anything, an administrator at a karaoke-app company adds an IAM `Deny` for `aws-external-anthropic:Get*` and `aws-external-anthropic:List*` on top of the vendor's `AnthropicFullAccess` policy. The vendor can still open flagged conversations on Claude Platform on AWS.

Those conversations come from the Safety Cases API, used to review messages flagged by automated safety monitoring. Its IAM actions are `RevealAccountComplianceReviewCases`, `RevealAccountComplianceReviewNotices`, `RevealAccountComplianceReviewItem`, and `RespondToAccountComplianceReviewCase`. Neither `Get*` nor `List*` matches any of the four, so the `Deny` never touches them. To block the vendor, the administrator names the four actions in the `Deny` statement with `Resource: "*"`.

The gap works in the other direction too. An `Allow` on `Get*` and `List*` gives a principal no access to Safety Cases.